Luis has seen migrations that produced COBOL written in Java syntax, with cryptic variable names that nobody could maintain. He wants to avoid inheriting another one. Step 2 of the `modernize-transform` command in the Code Modernization plugin tells Claude to write what a senior engineer in the target stack would write from the specification, and not from the legacy structure.

Claude is told not to mirror COBOL paragraphs as methods or keep names like `WS-TEMP-AMT-X`. It uses the target's idioms instead: records, streams, injection and proper error types. The implementation goes in `modernized/$system/$module/src/main/` and includes the domain model, service logic, API surface and configuration. Each class is linked in a short comment to the business rule IDs it implements, so Luis can see which rules a class carries even though the old layout is gone.